**Beta headers to remove for Claude Sonnet 5.6**

`context-1m-2025-08-07` and `interleaved-thinking-2025-05-14` are beta headers that Claude Sonnet 5.6 doesn't need. Messages API code migrating from Claude Sonnet 4.5, Claude Sonnet 4, or Claude Haiku 4.5 should drop them. The second is unnecessary because adaptive thinking runs between tool calls automatically. Code coming from Claude Sonnet 4 has two more to drop, marked below:

```text
context-1m-2025-08-07
interleaved-thinking-2025-05-14
output-128k-2025-02-19              (from Claude Sonnet 4)
token-efficient-tools-2025-02-19    (from Claude Sonnet 4)
```